Anthropic Sandbox Runtime (srt) does three things when a sandboxed process attempts to access a restricted resource. First, it blocks the operation at the OS level, which returns an `EPERM` error. Second, it logs the violation, using mechanisms that are specific to the platform. Third, it notifies the user. In Claude Code, that notification triggers a permission prompt.